To confirm that Anthropic is really using the permissions he set up, a developer of a fleet-maintenance scheduling assistant has been refreshing his Amazon S3 bucket and counting objects by hand. He is thinking about writing a polling script to do the counting.

His AWS account already keeps a more direct record. With customer-owned storage on Amazon S3, the part of Enterprise Frontier Safeguards (EFS, in beta) that keeps workspace data in your own bucket, Anthropic gets access through roles that you create in your account. Your account's logs record each time Anthropic assumes one of those roles, and these calls appear in AWS CloudTrail.

He opens CloudTrail and looks for the entries about the roles he created for Anthropic. The guide "Anthropic's calls in AWS CloudTrail" covers these records. This logging description applies to Amazon S3 buckets.